**Which timestamp goes on each control in my report?**

*I'm exporting Compliance API Security posture results to a spreadsheet with a "checked at" column, but the objects in `controls` have no evaluation time. Also, can I title the sheet "all security controls"?*

Copy the top-level `evaluated_at` value into every row. The endpoint evaluates the controls when your request comes in, and `evaluated_at` is the time at which every control in that response was evaluated. It is an RFC 3339 string in UTC:

```json
"evaluated_at": "2027-02-09T09:00:02.417305Z"
```

Don't substitute `attested_at` from a control's `attestation` object, since that records when an attestation was made.

Pick a different title for the sheet. The response has an entry for most of the organization's security controls, which is not a promise that all of them appear.